**`NativeMessagingUserLevelHosts` and Claude in Chrome on Windows**

`NativeMessagingUserLevelHosts` is a browser policy that decides whether Claude Desktop on third-party (3P) can reach the Claude in Chrome extension on Windows. Claude Desktop connects through a native messaging host that it registers for each user. With the policy disabled, as it is in Microsoft's security baseline for Edge, the browser ignores that host and Claude can't use the browser. Enabling the policy allows the connection, and it also lets the browser use other programs' per-user hosts.